**Q: My app calls Haiku 4.5 through the API. I saw it was "removed" on October 29, 2026. Do I have to migrate because of that?**

That removal doesn't force a migration. It didn't affect Claude Platform (API), where Claude Haiku 4.5 is still available.

The October 29, 2026 change concerned the model selector, the menu that people use to pick a model in the Claude apps. Anthropic took Haiku 4.5 out of that menu in chat, Claude Cowork, and Claude Design for the Free, Pro, and Max plans, including Claude Desktop and Claude Mobile, and Claude Haiku 5.5 replaced it there. Besides the API, Haiku 4.5 also remained unaffected in Claude Code and on Team and Enterprise plans.